For an API gateway allowlist at a solar-panel monitoring company, a developer must enumerate every path that the access-record verifier may call. The Access Transparency transparency log (beta) has six, all read-only `GET` endpoints beneath `https://api.anthropic.com/v1/compliance/transparency_log/`:

- `/checkpoint` returns the latest signed checkpoint, the statement that commits to the log's contents.
- `/keys` returns the verifier key set.
- `/inclusion` returns an inclusion proof for one event.
- `/consistency` returns a consistency proof from a checkpoint you hold to the latest one.
- `/tile/{level}/{index}` returns a Merkle hash tile.
- `/tile/entries/{index}` returns an entry bundle of leaf bytes.

The last two have variable path segments, so their allowlist rules need patterns. No rule for a write method is required, since none of the six modifies the log.